After an outage at her company's key server, Leila notices that Anthropic has stopped fetching the identity provider's signing keys. The server is repaired, and she wants fetching to resume.

On the `anthropic_federation_issuer` resource of the Anthropic Terraform provider (public beta), the read-only attribute `jwks_polling_disabled_at` shows this state. When it is set, Anthropic's JWKS (JSON Web Key Set) poller has paused polling for that issuer after repeated fetch failures.

Once the upstream JWKS endpoint is fixed, she re-enables polling by sending `jwks_polling_disabled: false` through the issuer update endpoint (POST).

How she sends it depends on the rules that the issuer backs. An OAuth caller cannot send this value when the issuer backs a rule with any scope other than `workspace:developer` or `workspace:inference`. In that case Leila must use a Console session.